`ant <resource>[:<subresource>] <action> [flags]` is the pattern that Anthropic CLI commands follow. The resource comes first, and a colon attaches a subresource when there is one. The action is a separate word, and flags close the line. In the example, `sessions` is a beta resource, `events` is its subresource, `list` is the action and `--session-id` is a flag.

```sh
ant beta:sessions:events list --session-id session_01...
```